Swapping the `model` value is only part of retrying a refused request from a Claude Message Batch. The other fields of the Messages API request have to suit whichever model receives the retry, so each retry calls for a check of its settings against that second model. One part of a multi-turn request needs no cleanup during this review, since the history can keep its thinking blocks.